**Skills in Anthropic's Customer Support plugin: how many, and what are they called?**

The plugin, part of Anthropic's knowledge-work-plugins repository, includes five skills. Each one covers the methods and standards for one area of support work:

- `ticket-triage`, for classifying and routing tickets
- `customer-research`, for researching questions across sources
- `response-drafting`, for communication practice, tone and templates
- `escalation`, for escalation tiers, format and impact assessment
- `knowledge-management`, for article standards and upkeep

The skills are listed separately from the plugin's five slash commands, which are `/triage`, `/research`, `/draft-response`, `/escalate` and `/kb-article`.